**Q: I keep mixing up `default_inference_geo` and `workspace_geo` when I read a Workspace with the Anthropic Terraform provider. What's the difference between them?**

One concerns inference requests and the other concerns storage. Both are read-only String fields in the `data_residency` nested attribute of the `anthropic_workspace` data source. `default_inference_geo` is the inference geo applied when requests omit the parameter, and its available values are "global" and "us". `workspace_geo` is the geographic region for workspace data storage, and its available value is "us". The storage region also carries a constraint: `workspace_geo` is immutable after creation, so it cannot be changed once the Workspace exists.